# Design note: the cloud environment behind a Claude Code project

A Claude Code project (Projects, in public beta on Pro, Max, Ultra, Team, and Enterprise plans) runs each task in a thread, and each thread is a cloud session unless Claude is allowed to run it on the user's computer. Every new cloud thread begins in the project's cloud environment.

## What the environment controls

Four things are set by the environment:

- the domains that threads can reach
- the environment variables they have
- the network secrets added to their requests
- whatever the setup script installs before Claude starts

Until someone picks an environment in **Project settings > Environment**, cloud threads use a default one.

## Where access problems get fixed

When threads need an internal API, a private package registry, or a token that the user's machine normally holds, the change belongs in the environment and not in the project. Network access, network secrets, and setup scripts are the environment features to adjust.

## What comes from elsewhere

MCP tools don't arrive through the repositories. A cloud thread leaves the servers in a repository's `.mcp.json` unloaded and draws its MCP tools from connectors, which are MCP servers connected once on the user's claude.ai account at claude.ai/customize/connectors.

## The self-hosted case

Choosing a self-hosted environment changes what repositories contribute. Cloud threads there don't load the skills, agents, or commands kept under `.claude/` in their repositories. A team using a self-hosted environment has to add those items to the runner image.